A florist likes the idea of help with her monthly marketing but wants to review the plan before any posts are written from it. In the retail boutique example of the content-strategy skill, in Anthropic's Small Business plugin, the "Next steps" come in that order.

The finished content brief, a plan of what to promote, goes first to the owner with the question "Does this feel right? Anything to adjust?" Only once it is approved is the brief passed to `social-content-engine`, another skill, to generate social posts, emails and graphics for the next 30 days. This fits what Anthropic says of the whole plugin: every skill pauses before taking action, and "nothing sends, posts, or gets paid without your say-so." The florist's moment to ask for changes to the plan is that approval question.